Before a sweeping rewrite of a billing module, Kwame, a staff engineer, wants his agent to study the code and propose its approach first. His agent's allow rules already auto-approve `Edit` and `Write`, so he worries it will begin changing files before he has read anything.

The Claude Agent SDK provides the `"plan"` permission mode for this case. In it, Claude explores and plans. Any edit made with Claude's file tools is sent to the application's `canUseTool` approval callback, even when an allow rule matches that edit, so Kwame's existing rules don't wave those edits through.

He sets `permissionMode` to `"plan"` in his TypeScript options (`permission_mode` in Python) and handles the edits in his callback. The mode suits situations that call for a plan first, such as a code review or the lead-up to a large change.